At the end of its run, the demand-intake skill in Anthropic's claude-for-legal litigation-legal plugin generates a slug, a short identifier built from the title, the counterparty and the year-month. It then writes the intake file here:

```
~/.claude/plugins/config/claude-for-legal/litigation-legal/demand-letters/[slug]/intake.md
```

Finally it confirms with the user: "Intake saved. Run `/litigation-legal:demand-draft [slug]` when ready."